**Filling `data/` with a CA and server certificate**

To get a certificate authority (CA) and the proxy's server certificate written to `data/` for a Claude Enterprise MCP tunnel on Docker Compose, work in the first host's deployment directory; a CA found in `data/` is retained. Tokenless cases, such as your own CA, use:

```bash
docker compose run --rm -T setup
```

Every other case, including a newly issued setup token, prompts for the token:

```bash
(
  printf 'Setup token: '; read -rs API_TOKEN; echo
  export API_TOKEN
  docker compose run --rm -T -e API_TOKEN setup </dev/null
)
```

On research preview tunnels this applies from release 3.0.0. A log ending in `init completed successfully` marks a finished run of the `setup` component.